**Incognito chat deletion and `chatSessionRetentionDays`**

An incognito chat in Claude Desktop on third-party platforms (3P), available in version 20.10192.0 or later when `incognitoChatsEnabled` is `true`, is removed from the device when the app quits or restarts, or when the user signs out. After a crash, removal happens the next time the user starts the app. While the app remains open, it deletes an incognito chat that nobody has used for 30 days; if `chatSessionRetentionDays` is set, that number of days applies instead. A deleted chat can't be recovered.